**Lab exercise: measuring latency levers on Claude Haiku 5.5**

*Goal.* Find out which change most speeds up a search-query router that runs on `claude-haiku-5-5` through the Claude API. Published latency ratings compare models with one another, and Claude Haiku 5.5 is rated Fastest in the current lineup. Real response time still varies with prompt length, output length and thinking effort, so it has to be measured.

*Setup.* Collect 200 sample queries. Before the first run, have your script query the Models API and save what it reports about the model's capabilities and limits, so that your lab notes hold values read programmatically.

*Trials.* Latency can be cut in four ways. Change one at a time.

1. **Model.** Run the samples on Claude Haiku 5.5 and on Claude Sonnet 5.6, which is rated Fast.
2. **Effort level.** Start with `effort` unset, which gives `medium` on the Claude API. Claude Haiku 5.5 has adaptive thinking switched on by default and chooses when and how much to think, so this baseline may include thinking. Then change `effort`, the parameter that steers thinking depth, and record both time and routing accuracy.
3. **Prompt shape.** Shorten the instructions and ask for the route name alone.
4. **Streaming.** Stream the output and note when the first text arrives.

*A trap in trial 3.* If the router uses prompt caching, count tokens after trimming. Claude Haiku 5.5 has a minimum cacheable prompt length of 512 tokens, and an 800-token prompt cut to 450 tokens drops below it.

*Report.* Give one row per trial with time, accuracy and prompt token count, and state which change you would ship.